**Q: Engineering plugin, `/code-review`: which vulnerabilities are on its security list?**

The security dimension of the code-review skill, found in the Engineering plugin of Anthropic's anthropics/knowledge-work-plugins repository, covers six lines of checks:

- SQL injection, XSS (cross-site scripting) and CSRF (cross-site request forgery)
- authentication and authorization flaws
- secrets or credentials in code
- insecure deserialization
- path traversal
- SSRF (server-side request forgery)

Security is one of four dimensions in the skill's review, alongside performance, correctness and maintainability. If these issues are your main worry, the skill's tips suggest saying "Focus on security", which narrows the review.